Priya supports about two hundred analysts at a consulting firm, and she wants to control whether they add their own plugin marketplaces or upload plugins in Claude Desktop. The firm serves Claude Desktop's configuration from a Claude apps gateway, which is already on a current version, yet many analysts have postponed app updates for months.

The relevant keys are `userPluginMarketplacesEnabled` and `userPluginUploadsEnabled`, set in the `desktop` block of a gateway policy, which holds Claude Desktop settings as flat key names. Both have two version requirements. The gateway server needs Claude Code v2.1.260 or later, and members' machines need Claude Desktop 1.37937.0 or later. A current gateway satisfies only the first, so Priya updates the analysts' apps before she relies on either setting. For other keys, she can look in Claude Desktop's managed configuration reference, which lists the release that first reads each one.